## A summary that breaks off: is more text coming?

No more text follows within that run. Suppose a Python agent on the Claude API has finished its tool calls and its closing summary gets cut short. The shortened text is the final message, and the application receives it in that form. This differs from a turn that stops with `pause_turn`, which is resumed automatically from `anthropic` 1.1.0. Both behaviors describe the SDK's streaming beta tool runner, started with `client.beta.messages.tool_runner(..., stream=True)`.

```python
message = stream.get_final_message()
print(message.stop_reason)  # shows why the turn ended
```